An open-source contributor, Farid, asks an agent about a project's build status and then wants to dig into the failures without restating which repository he means. He is using `send_query`, the async Python helper in `observability_agent/agent.py` from the Claude Cookbook's observability agent notebook (September 12, 2025). It wraps a Claude Agent SDK agent connected to the GitHub MCP (Model Context Protocol) server. The function supports multi-turn conversations: the follow-up call passes `continue_conversation=True`.

```python
from observability_agent.agent import send_query

result1 = await send_query("What's the current CI status for facebook/react?")

result2 = await send_query(
    "Are there any flaky tests in the recent failures? You can only make one tool call.",
    continue_conversation=True,
)
```

Only the second call carries the flag. Its question never names facebook/react, because it continues the first exchange. In the notebook's recorded run, the follow-up made a single `mcp__github__search_issues` call.